# Predict the result: four edits to an `ant` session loop

The script below uses `ant`, the Anthropic CLI, to follow a Claude Managed Agents session (a `beta:` resource) whose ID is in `$SID`. It needs `jq` and `ant` 2.14.1 or later. Predict the effect of each edit before reading the answer.

```sh
exec {stream}< <(ant beta:sessions:events stream --session-id "$SID" \
  --transform '{type,text:content.#(type=="text").text,err:error.message}' --format jsonl)
sleep 1

ant beta:sessions:events send --session-id "$SID" \
  --event '{type: user.message, content: [{type: text, text: "List the open TODOs"}]}' > /dev/null

while IFS= read -r -u "$stream" event; do
  case $(jq -r .type <<<"$event") in
    session.status_idle|session.status_terminated) break ;;
    session.error) printf '\n[Error: %s]\n' "$(jq -r '.err // "unknown"' <<<"$event")" ;;
    agent.message) jq -r '.text // empty' <<<"$event" ;;
  esac
done
exec {stream}<&-
```

**Edit 1: move `send` above the first `exec`.** Early events are lost. The stream delivers only what the session emits after the stream opens, so anything produced between the send and the connection never reaches the loop.

**Edit 2: delete `sleep 1`.** The order is right, but a race remains. `ant` prints nothing at the moment the stream connects, so the script has no signal to wait on, and a message sent too soon can still cause missed events.

**Edit 3: add `break` to the `session.error` branch.** The loop now quits on an error that the session may retry. The original branch prints the message, or `unknown` when there is none, and goes on reading. Only `session.status_idle` and `session.status_terminated` end the loop, while `agent.message` prints its text, or nothing when the text is absent.

**Edit 4: remove `-u "$stream"`.** `read` no longer takes input from the event stream. Process substitution in the first `exec` placed the stream on a file descriptor whose number is in `$stream`; `-u` selects that descriptor, and `exec {stream}<&-` closes it at the end.